A probabilist suspects that the conjecture he is testing is false, and he worries that the coordinating session might pass its own hunches to the helpers or hurry them along, tilting their answers.

The math-proof plugin's `/math-proof:siege` skill forbids that. It contains fixed texts: briefs for the judge, which writes each round's questions, and a prompt for the workers, which answer them. The orchestrating Claude session substitutes DIR with the run directory's absolute path and fills the other bracketed slots, such as {Q} for a query file's stem, with the values named. Everything else is sent verbatim.

The rule lists what may not be added to any brief or prompt: encouragement, hints, opinions about the problem, deadlines, or summaries of results. This fits the orchestrator's role in the skill, which is to follow the steps exactly and do none of the mathematics itself.